A woman who runs three bakeries ends each week with a browser full of tabs for bills, customer messages, and promotions. She wants to hear whether another owner with several locations has pulled that work into one place.

Anthropic shared such an account from an early tester of Claude Duet, the app in which Claude works as a proactive agent. Amin owns Shahs of Kabob in South Florida, which has about 110 employees. He has used Claude Duet for accounting, customer support, and marketing, and has worked through his invoices store by store. "It brings it all together," he said. "I don't need to open up 100 tabs." Amin was among the small business owners and entrepreneurs to whom Anthropic gave early access to the app.